**Publishing, exporting or finishing by hand**

An edit directed from Claude does not have to end there. If manual finishing is wanted, the project can be opened in the Descript editor; if a different editor will take over, captions or a timeline can be exported for it; and if the video is ready, it can be published. The Claude marketplace lists these options for Descript, the video and podcast editing plugin.